**Three writing skills in Saypage compared**

According to its Claude marketplace listing, the Saypage plugin lets users write Reels, captions, carousels and weekly content calendars, and manage their Instagram comments, posts and insights from the conversation. Three of its skills produce text that followers read, each in a different place.

| Skill | What it produces | Parts |
|---|---|---|
| instagram-caption | An Instagram caption | First line, body, one call to action, search words, up to five hashtags |
| carousel-post | An Instagram carousel, planned and built | Cover that makes people swipe, one point per slide, summary worth saving, one ask |
| dm-writing | Messages and button labels for a Saypage comment-to-DM automation | Opening message, link message, follow request, email request, public reply |

Two of the skills limit the request made of the reader: a caption has one call to action, and a carousel has one ask. Both also account for how the post is displayed. The caption is written to work before the "… more" cut, and the carousel skill checks the crop of every slide with Saypage's post preview ahead of publishing.

The caption and DM skills meet at the keyword. An instagram-caption draft often includes a "Comment KEYWORD" ask tied to a Saypage DM automation, and dm-writing supplies the wording for that kind of comment-to-DM automation, where DM means an Instagram direct message. Beyond automations, dm-writing has a second job, which is helping the user answer someone who wrote first.